The Join Meeting Pattern for the Electron Meeting SDK, found in the partner-built Zoom plugin of Anthropic's knowledge-work-plugins GitHub repository, closes its list of operational checks with one about default settings. The check reads: "Apply settings defaults (audio/video/share) before join when supported." It covers three areas, namely audio, video and share, and it places the work ahead of joining the meeting. The instruction is conditional and applies when doing so is supported.